First-time users can't go straight from Claude's approval to a freshly created account in your app. Between those two moments, show the person your own terms and your privacy policy, and create the account only afterward. The policy has to address data like names and email addresses that arrive through the sign-in. Anthropic's term for that is Sign-In Data, and the requirement to maintain and present the policy appears in Section 2 of the Linked Identity Terms for Sign in with Claude (beta).